After a refused charge, a pet-store chatbot platform shows the shop owner a "Top up" link and fires one retry the moment the owner returns. When that retry fails, the interface declares the payment broken.

That verdict comes too early. In Claude Platform OAuth linked billing (beta), where each shop's Claude organization pays for the app's Claude API requests, a credit purchase can take some time to apply. A request soon after it can still get 402 `linked_organization_spend_limit_reached`. A shop that had no billing set up before the purchase can get that code or keep getting 403 `user_profile_not_billable`. In both cases, try the request again later, and tell the owner that the purchase may still be applying.

Don't treat a positive balance as proof of a bug, either. Some credits can't pay for linked billing requests, so an organization holding more than $0 USD can still receive the `402`.